**Q: I assumed the claude-for-legal DPA review only looks for Standard Contractual Clauses when data leaves the country. Is that right?**

No, its list is broader. The `dpa-review` skill in the privacy-legal plugin of Anthropic's claude-for-legal repository tells Claude to work out which transfer mechanism is required or available for each origin/destination pair in a Data Processing Agreement (DPA). Its examples of such mechanisms are Standard Contractual Clauses (SCCs), the UK Addendum or IDTA, BCRs, and derogations. For SCCs the skill is more specific, asking for "their applicable version/module". The list is introduced with "e.g.", so these are examples of international data transfer mechanisms and not a closed set.